**I'm signed in to the Claude Console under our parent organization and need a child's UUID for `axt-verify --org`. The events already have an `organization_uuid` field, so can I copy that?**

Don't use it. The UUID must not come from the Compliance API responses that you are verifying, because `axt-verify` derives the expected origin of the Access Transparency transparency log (in beta) from it, and that origin is something you hold independently of the API.

The Console offers two routes. Switch to the child organization in the account menu at the bottom of the sidebar, then open the Organization page at `platform.claude.com/settings/organization`. Alternatively, find the child in your parent organization's list of organizations.